A corporate launcher is the program through which an organization starts Claude Code, and Claude Desktop on 3P can start its Code sessions through it on macOS and Linux devices and on macOS and Linux SSH hosts. Once an administrator sets `claudeCodeProcessWrapperEnabled` to `true` and names the launcher in Claude Code's managed settings, the session depends on that launcher. If Claude Desktop can't use the named launcher, the Code session doesn't start at all. A missing credential behaves differently: that session starts, and each reply fails instead.